A chart of connector adoption at a semiconductor distributor draws a gap wherever a value is empty. After a refresh in late November 2026, several gaps have filled with numbers and other bars have grown. The developer checks whether his rendering code changed, and it did not.

The data changed. His chart reads `individual_auth_distinct_user_count` and `managed_auth_distinct_user_count` from the Get Connector Usage endpoint of the Claude Enterprise Analytics API. In chats that the session counting change had reached (a new rule for when a chat counts as a session), both fields left out users who used a connector.

The fix announced on November 23, 2026 restored most of those users for most organizations, so values can be higher and can show a number where `null` used to be. It applied to data for November 19, 2026 (UTC), and later. Earlier days were not recounted.